**I remember giving Claude a fixed token budget for reasoning. Is extended thinking still how I should build this?**

Not for new work. Extended thinking, the mode that uses a fixed token budget, is deprecated and belongs to earlier Claude models.

On the Claude Messages API, adaptive thinking lets Claude decide how much reasoning each request needs. With Claude Opus 5.6 in the Python SDK, for example, pass this argument to `client.messages.create`:

```python
thinking={"type": "adaptive"}
```

To get more or less reasoning, adjust effort, the setting that changes how readily and how deeply Claude thinks. Raise it for shallow answers, and lower it when routine requests are too slow or costly.